`Your claude.ai account already has a connector` is one of the messages that does not stop `claude mcp add --web`. This Claude Code command adds a remote Model Context Protocol (MCP) server to your claude.ai account as a connector, and it continues after printing the message. If claude.ai then says the address is already added, connect the connector that is already there instead of adding another.